Every morning, each developer on Oleg's mobile team opens Claude Code and pastes the same sentence from a shared note: a request to follow the local build log in the background and mention failures. People forget, and new hires don't know the note exists.

What they are requesting by hand is a monitor, a background watch that lets Claude react when something changes without pausing the conversation. Ordinarily someone asks Claude to start one through the Monitor tool.

Claude Code plugins offer another route, called plugin monitors. A plugin can declare monitors, and these start automatically when the plugin is active, so nobody has to ask Claude. If Oleg declares the build-log watch in a plugin that his team uses, it starts for each developer who has that plugin active, and the shared note can be retired.